**I was under the impression that joining the MCP GitHub organization lets you merge PRs. Why can't I?**

Organization membership and merge rights belong to different roles. On the Model Context Protocol contributor ladder in SEP-2148 (created 2026-01-15), Members get GitHub organization membership and triage rights, while merge rights start at Maintainer.

A Maintainer is an area steward with operational responsibility, and the role's key privileges are merge rights and release participation. It requires a minimum of 6+ months as a Member. Reaching six months does not promote you automatically, because advancement is discretionary and can take longer. A shorter path needs explicit Core Maintainer approval with a documented rationale. These terms come from a Final SEP, which records the design as accepted without later changes.